Hannah, a freelance developer, has an agent in which Claude produces tutorial videos for a client. After each run she opens the output herself and checks it against a handwritten list. She would like the agent to run those checks without her.

The place for that list is the agent's system prompt, the instructions a developer gives Claude to guide its work. Developers can use it to steer Claude toward environment inspection, meaning observation of the results of its own actions. For a video creation agent, the instructions might read:

```
Use the bash tool to run whisper.cpp and generate caption files with timestamps to verify dialog placement.
Use FFmpeg to extract screenshots from the video at regular intervals to confirm visual quality.
Check file sizes and formats before attempting uploads.
```

Steps like these help Claude catch errors early and ensure that the final output meets expectations.